**Q: I've been wrapping everything in tools, including our schema docs and a log file. It works, but it feels clumsy. When would something other than a tool be the better fit?**

Both of your examples are cases for a resource, the Model Context Protocol (MCP) primitive for URI-identified data that the host reads and loads into context. The reference on resources and prompts in the `build-mcp-server` skill (`mcp-server-dev` plugin, anthropics/claude-plugins-official) lists three situations where a resource beats a tool:

- Large reference data that Claude should be able to browse, such as docs, schemas and configs.
- Content that changes independently of the conversation, such as log files and live data.
- Anything where "Claude decides to fetch" is the wrong mental model.

Your schema docs fall under the first item and your log file under the second.